Hao Afolabi, a graduate student, has a background session crunching survey data and tries to switch on automatic memory from inside it. The option won't turn on, and Hao suspects a bug.

It is intended. Claude Code 2.1.285 changed `/memory` so that Auto-memory can no longer be turned on from a background session, or from a session that one of Claude Code's own tools started. Turning Auto-memory off from those sessions still works.

To enable it, Hao runs `/memory` from a session that is neither running in the background nor launched by one of Claude Code's tools. If Hao later wants it off mid-run, the background session can still do that.